Tomás is writing a client that will connect to several Model Context Protocol servers from different teams, and he wonders whether to wait for updates to arrive or go and fetch them. In MCP Tasks, the extension that represents a slow operation as a task with its own ID, polling is the default: the client calls `tasks/get` with the `taskId` to learn the current status.

Pushed updates are an alternative that depends on the server. If a server supports task notifications, which it sends as `notifications/tasks` and which clients opt into through `subscriptions/listen`, the client can rely on them instead of polling. For Tomás, that means implementing `tasks/get` polling as the baseline for every server and switching to notifications only for the servers that support them.